The owner of a small design studio leaves a client meeting knowing that someone has to schedule the follow-up and act on the requested website changes, and that nobody has been assigned to either job. Claude Duet, from Anthropic, is meant for work like this. It is a proactive agent for work, available as a standalone app, and "proactive" means that it picks up tasks without waiting to be asked. Throughout the day it checks connected tools such as email and calendar. It might propose a time for the next client call, build a slide deck the owner has been putting off, or prototype a website update from a meeting transcript. Claude Duet can tee up drafts in the apps the owner already uses, and the owner stays in control of what gets sent.